Late on a Friday, Oluwaseun, a site reliability engineer at a ticketing company, tries to revive an old setup that once let a batch job obtain Anthropic access tokens. His request comes back with a 400.

He is calling the Claude API's Update Federation Rule endpoint, `POST /v1/organizations/federation_rules/{federation_rule_id}`, which edits a federation rule: a binding between an external OIDC identity and Anthropic. Two causes of a 400 are worth checking. First, every service account and workspace that the request references must exist in his organization; invalid references are rejected with a 400 error. Second, the rule may be archived. Archived rules cannot be updated, and attempting it returns 400.

His rule turns out to be archived, so retrying the update won't help. He creates a new rule instead.